`ghe_configuration_created`, `ghe_configuration_updated` and `ghe_configuration_deleted` are three activity types in Anthropic's Compliance API activity feed, which is read with `GET /v1/compliance/activities`. They record an admin creating, updating or deleting a GitHub Enterprise (GHE) configuration. Every activity of these types has an `actor` and a `ghe_configuration_id`, the string ID of the GHE configuration involved. Neither of these two fields is optional.